A coffee roaster's developer has been copying screenshots from three places to answer one question each Monday: what did our Claude screening setup do last week? The roaster uses Inference hooks, the Claude Enterprise feature that holds staff prompts and tool calls until the company's own AI security server returns an allow or deny verdict.

She can read one source instead: the organization's Activity Feed, which serves as the audit trail for Inference hooks. It records four kinds of activity:

- changes to the configuration
- denials
- circuit breaker trips, when sustained server failures stop enforcement
- requests that proceeded uninspected because no verdict could be obtained (logged only with **Enforce verdicts** on and **Mode** set to **Allow the request**)

Every denial record also carries identifiers, so she can join it to the matching record her own server stored.